When detailed information needs a home, it goes into references/, and common patterns get new entries under examples/, while SKILL.md stays lean and centered on core concepts. An update also means changing the version in the SKILL.md frontmatter and checking that all documentation is written in imperative/infinitive form. Together these make up the five maintenance steps in the README of plugin-dev's plugin-structure skill for Claude Code.